Last month Fatima's team renamed their build script, and she suspects that Claude saved a note with the old name. She is a backend developer working in VS Code, and she wants to see what was saved and fix or remove the stale entry.

The **Memory** entry in the Claude Code VS Code extension is the tool for this. She types `/` in the prompt box to open the command menu and selects **Memory**. The entry turns auto memory on or off, which requires extension v2.1.274 or later. On v2.1.275 or later it also lets her read, edit or delete saved memories.

Those three actions are available while auto memory is on, so Fatima leaves it on while she finds the outdated memory and edits or deletes it.